**Connecting the Claude Office add-ins to an existing gateway**

An organization that routes model requests through its own LLM gateway supplies two values when deploying Claude for M365: the gateway's URL and its token. Nothing is created in the organization's cloud account on this connection path. Determining the API format, producing the add-in manifest and taking care of Azure admin consent all happen in the guided flow that collects those values. An admin starts it inside Claude with `/claude-for-msft-365-install:setup`, a command of the `claude-for-msft-365-install` plugin.